**IRC Claude pilot in Burkina Faso: how long did it take?**

About six months, counted from onboarding to active use. That figure comes from Anthropic's customer story on the International Rescue Committee (IRC). The pilot was part of a new approach to health data visualization that the IRC began trying in 2025, when it deployed Claude Enterprise to frontline health staff and measurement specialists. Burkina Faso was one of the pilots and was supported by an in-kind license from Anthropic. In it, the IRC used Claude to create a customized visualization template, rendered as a single HTML file, from the Burkina Faso team's list of 15 core indicators.